**Is there a monthly ceiling on spend, even when Google bills me?**

*I figured Marketplace billing meant Claude Models on Google Cloud (Anthropic managed) was uncapped. If there is a ceiling, what happens when we hit it mid-month?*

A ceiling exists for organizations in the Start, Build, and Scale usage tiers. Each of those tiers carries a monthly spend cap, and when you reach it, API usage pauses until the next month.

To raise the cap, or to get access back sooner, request higher limits. In the Claude Console, open the **Rate limits** page, click **Request higher limits**, and state that you need a higher monthly spend cap in **What are you building, and why do you need higher limits?**. Organizations with HIPAA readiness, zero data retention, or customer-managed encryption keys contact their Anthropic account representative or sales.